**Q: I've worked with Claude artifacts before. What's the actual call sequence morning-plant-pulse follows to publish, first run versus later runs?**

The morning-plant-pulse skill in the Claude for Manufacturing plugin gives Claude two sequences. When the site's Operations Command Center dashboard already exists, Claude should `read` it, `query` the `pulse_days` collection of stored day records, `set` the new day record, compute the trend from the stored records in code, and publish to the same `url`.

On the first run, Claude back-fills day records from the exports, publishes with `capabilities: {db: {}}` and the fixed title, and sends the records with `batch` against the new URL. It then writes that URL to the `## Dashboards` line on the Open work page and calls `open` on the dashboard so that the person sees it.